**`mcp_toolset` with the `auto` policy in Claude Managed Agents**

`mcp_toolset` grants a Claude Managed Agents agent access to the tools of a connected MCP server. Its default permission policy is `always_ask`, which pauses for approval. To apply `auto`, where calls are evaluated server-side, declare the MCP server in `mcp_servers` and reference its name from the toolset. Calls to the third-party service can then run with no one reviewing them.

```json
{
  "mcp_servers": [{ "type": "url", "name": "github", "url": "https://mcp.example.com/github" }],
  "tools": [
    {
      "type": "mcp_toolset",
      "mcp_server_name": "github",
      "default_config": { "permission_policy": { "type": "auto" } }
    }
  ]
}
```